For a clinical trial protocol draft from Claude to follow a company's own template, the team has to supply that template and tell Claude to use it, as in the prompt line "Follow our template and save the draft as a Word document." Although that prompt asks for Word output, the format for the template itself is Markdown, a file with the .md extension.